Every evening, Oren logs out of his employer's account in Claude Code and logs in to his own to work on a chess app. Every morning he reverses it, repeating setup each time.

He can stay signed in to both by giving each account its own configuration directory. When starting `claude`, he sets the `CLAUDE_CONFIG_DIR` environment variable to the directory for the account he wants:

```bash
CLAUDE_CONFIG_DIR=~/.claude-work claude
```

Each directory has its own settings, session history, and claude.ai login or API key, so his work and personal accounts remain separate.

There is one exception. Separate directories don't keep apart two Claude Console sign-ins made without an API key, because Claude Code stores that kind of sign-in outside the configuration directory.